**Portable script paths in Claude Code plugins**

Portability is the reason a plugin's hook command should begin its script path with a variable that points at the plugin directory. A command hook that runs a validation script is therefore written as `"command": "bash ${CLAUDE_PLUGIN_ROOT}/scripts/validate.sh"`, and one that loads context as `"command": "bash ${CLAUDE_PLUGIN_ROOT}/scripts/load-context.sh"`. Anthropic's hook-development skill for Claude Code states the rule directly: "Always use ${CLAUDE_PLUGIN_ROOT} in hook commands for portability".